Embedding a Zoom meeting in a macOS app involves several pieces of work: showing the meeting with the default UI or a custom UI, authenticating with PKCE plus SDK auth, handling the flows for starting a meeting as host and for joining one, and working with desktop meeting feature controllers. In the Zoom plugin for Claude, hosted in anthropics/knowledge-work-plugins, all of these topics fall under the skill called zoom-meeting-sdk-macos.